# Troubleshooting subscriptions in the MCP Events extension

These entries rely on MCP SEP-3415 (Events extension, created 2026-10-05, status Final). Its SDK guidance is non-normative and its Python API is illustrative.

**`NoCompatibleDeliveryMode` is raised.** The client SDK compares the event type's advertised `delivery` list with the modes that the client is configured for, and prefers webhook, then push, then poll. This error means that no listed mode is usable by this client. Compare the list with the client's configuration.

**A forced mode errors.**

```python
sub = await client.subscribe("email.received", arguments={...}, delivery="push")
```

This call fails if the server does not support push. With `delivery="webhook"`, there are two possible causes: `WebhookConfig` is missing, or the server lacks webhook support. The override applies per subscription, and `delivery="poll"` is the third value.

**The receiver gets an unknown subscription `id`.** For the `verification` envelope on a first subscribe, this is expected. The webhook receiver should test the registered secrets that have no `id` yet, echo the challenge when one verifies and tie the `id` to that secret. The SDK never sees the envelope.

**Webhook events stop arriving.** Look at the refresh loop. The SDK calls `events/subscribe` again ahead of `refreshBefore` and inspects `deliveryStatus` every time to detect delivery failures. A no-expiry grant reduces the loop to an occasional health check. Also check whether the code called `sub.cancel()`, which makes the SDK send `events/unsubscribe` for eager cleanup.

**It is unclear which webhook is failing.** In the SEP's GitHub example, GitHub reaches the MCP server through GitHub's native repository webhooks, which are configured on the server side and lie outside the extension. Only the hop from the server to the forward proxy is the `events/subscribe` webhook. The two are unrelated.